A customer receiving a quote prepared with Anthropic's Claude for Manufacturing plugin sees no hours, no ranges and no labels saying how hours were estimated. The plant, by contrast, can see for each operation whether its hours came from first principles, the design, closed-job actuals or a current routing, along with the spread and the gap between two disagreeing sources. If actuals resemble backflushed standards, they get a flag and cannot outrank the design. All of this detail lives on the quoting chain's internal sheet.